Once files exist in the Claude Files API, a TypeScript developer has four housekeeping jobs: seeing which files are stored, inspecting a single one, removing one, and fetching content. Each job maps to a method on the SDK's `client.files` object (version 0.119.0 onward, out of beta). Enumerating is done with `list`, inspection with `retrieveMetadata`, removal with `delete`, and content retrieval with `download`.

```typescript
for await (const f of client.files.list()) console.log(f.id); // enumerate
const meta = await client.files.retrieveMetadata(fileId); // inspect
const response = await client.files.download(fileId); // fetch content
await client.files.delete(fileId); // remove
```